The worked example `okonkwo-campaign.md`, for the social-content-engine skill in Anthropic's small-business plugin, sets a precondition for Canva generation. Every image upload must first poll to success, meaning its status is checked until it reports success, and each asset ID must be recorded. In the example, the owner of the sample company Okonkwo Mechanical supplies a before photo and an after photo for a Jul 15 post, and generation starts only once both meet those conditions.